Shift leads at a ceramics factory want kiln alarms relayed to Slack by an agent. One lead has approved access, so the plant's Java service has her tokens in memory and has already created a vault for her, the Claude Managed Agents store for MCP server credentials.

Saving the login takes one call on the Anthropic Java SDK's beta client. The vault ID comes first, and `auth` is a `BetaManagedAgentsMcpOAuthCreateParams` naming the Slack MCP server, the access token, its expiry and the refresh settings:

```java
var credential = client.beta().vaults().credentials().create(vault.id(),
    CredentialCreateParams.builder()
        .displayName("Alice's Slack")
        .auth(BetaManagedAgentsMcpOAuthCreateParams.builder()
            .mcpServerUrl("https://mcp.slack.com/mcp")
            .accessToken("xoxp-...")
            .expiresAt(OffsetDateTime.parse("2026-04-15T00:00:00Z"))
            .refresh(BetaManagedAgentsMcpOAuthRefreshParams.builder()
                .tokenEndpoint("https://slack.com/api/oauth.v2.access")
                .clientId("1234567890.0987654321")
                .scope("channels:read chat:write")
                .refreshToken("xoxe-1-...")
                .clientSecretPostTokenEndpointAuth("abc123...")
                .build())
            .build())
        .build());
```

The returned `credential` has an `id()`, which a later token rotation passes to `credentials().update`.